**`tool_addition` and `tool_removal` with async tools**

`tool_addition` and `tool_removal` blocks change the tools in the middle of a Claude Messages API conversation, and async tools support them. A custom tool that a `tool_addition` block defines can have async calls. After a `tool_removal` block withdraws a tool, a call to it still accepts late results. One requirement applies: in a request with a running result (`status: "running"`) or a late result, the wait tool must be available after the last message. Otherwise, the request returns a 400 error.